Between meetings, a general counsel named Dmitri wants to set up a contract review tool for his small team. He asks how much time to block out and what to gather beforehand.

Setup for the Commercial Counsel plugin in Anthropic's claude-for-legal repository is a conversational interview that takes about ten minutes. He starts it with this command:

```
/commercial-legal:cold-start-interview
```

Dmitri should have 5-10 recent signed agreements ready to share. More is better, and 20 gives a clearer pattern. The plugin asks for signed agreements so that it can see the team's positions as they appear in real deals. The interview also asks about his playbook positions and escalation rules, then writes what it learns into a plain-English practice profile that the other skills read.